A sales administrator forwards a messy thread in which the quantity appears twice with different values, the finish is never mentioned, and the payment terms look unusual. She asks what she will get back besides a filled-in form.

The customer-inquiry-intake skill of the Claude for Manufacturing plugin returns several further outputs. Open questions come as plain sendable email text. A missing register lists what was never stated: the field, why it matters, and where it should have come from. An ambiguous register lists what was stated more than once, with every value, its source, and why the difference matters.

The bid/no-bid recommendation gives its reasoning and specific constraint violations, and is marked provisional while questions are open. A staleness notice appears if the configured interval has passed without a reply. A customer term that clashes with the plant's standard is flagged, never silently accepted.